A hotel's guest chat runs on Claude Sonnet 5.5 (`claude-sonnet-5-5`). The developer wants replies to begin without a reasoning step in front, so he sends `thinking: {"type": "disabled"}`. The Claude API answers with a 400 error.

Claude Sonnet 5.5 rejects the `disabled` type. The model uses adaptive thinking by default, meaning that Claude determines when and how much to think. Its up-front thinking, the reasoning that comes ahead of the response, is turned off with the `between_tools` type. The relevant Messages API request fields look like this:

```json
{
  "model": "claude-sonnet-5-5",
  "thinking": {"type": "between_tools"},
  "output_config": {"effort": "medium"}
}
```

Two conditions apply. The `effort` level, which steers thinking depth, has to be `high` or below, meaning `low`, `medium`, or `high`. The `between_tools` type also takes no other field, so the `thinking` object holds `type` alone, without `display` or `budget_tokens`.